The discovery report is the structured output of `/brand-voice:discover-brand`, a command in Tribe AI's Brand Voice plugin that searches connected platforms for brand materials. It has four kinds of content: sources, brand elements, conflicts and open questions. Once the report has been presented, the command has Claude offer four next steps, which are to generate guidelines, resolve open questions, save the report, or expand the search.